Every job card in a podcast production tool carries the same hard-coded title and the same four stage labels, even when the agent planned something different. The developer wants each card filled from the real job.

The `workflow_run.created` event in Claude Managed Agents (beta) supplies that data. It arrives on the session's stream when the agent has dynamic workflows turned on, and it signals that a workflow run was created. It includes `workflow_run_id`, the run's `name` and `description`, and `phases`, which are the phases declared for the run. In C# and Go those fields are `WorkflowRunID`, `Name`, `Description` and `Phases`.

The card should be drawn from this event directly. A status event follows `workflow_run.created`, but after an interrupt it might not, so a card that waits for a status before rendering could stay blank.